**Persistent approvals for MCP tools in Claude Desktop on 3P**

Claude Desktop on 3P, the third-party deployment of the desktop app, lets administrators control through managed configuration whether people can save an approval for an MCP (Model Context Protocol) tool. A saved approval comes from choosing "Always allow", and two boolean keys govern that choice.

The broader key is `mcpPersistentAlwaysAllowEnabled`, labeled "Allow persistent tool approvals" in the app. It has been available since version 1.24012.9 and defaults to `true`, which offers the persistent "Always allow" options. An administrator who disables it limits tool approvals to a single call or a single session. Approvals already saved in the Claude tab then stop applying, and even the read-only tools of known connectors ask. Scheduled tasks reuse no approvals unless `mcpScheduledTaskApprovalLifetimeDays` is 1 or more. Code is a partial exception, because hooks and allow rules set by a user or a project still apply there.

The narrower key is `mcpWriteToolsAlwaysAllowEnabled`, labeled "Allow persistent approvals for write tools" and available since 19.9903.0. It concerns only MCP tools that are not marked read-only, and it lets people choose "Always allow" for them. Switching it off cancels the effect of approvals that people saved for those tools. A person can still allow such a tool for one task, and scheduled tasks keep the approvals they have.

The two keys are ordered: `mcpWriteToolsAlwaysAllowEnabled` does nothing while `mcpPersistentAlwaysAllowEnabled` is off.